A starting sequence for managing tool context in a high-volume Claude Platform agent has four steps:

1. Prompt caching: enable it on tool definitions from the start.
2. Tool search, which loads definitions on demand: add it at 10 or more tools, or when baseline context usage becomes noticeable.
3. Context editing, which removes old tool results: add it when individual conversations run long enough that early results are irrelevant.
4. Programmatic tool calling, which runs tool calls from one script: consider it if repetitive chains of small tool calls could run as a single batch.